Repeated DNS or network errors between Anthropic and your AI security server raise one health reading in Claude Enterprise Inference hooks and leave another untouched. Such errors can't trip the circuit breaker that halts enforcement, so no trip time appears under **Circuit breaker tripped**. They are still included in the 2-minute average of all webhook failures, which is why **Failures per minute** climbs.